**Worked Example: Oversight Text for a Class II Implant Study**

Suppose a sponsor is drafting a protocol for a large multi-site trial of a Class II implanted device on the 510(k) pathway, using the clinical-trial-protocol skill from Anthropic's anthropics/life-sciences repository. The steps apply the skill's guidance for Sections 10.5 and 10.6.

**1. Class.** The skill says Class II devices may be either significant or non-significant risk, so class alone settles nothing here. By contrast, Class III is usually significant risk and requires premarket approval (PMA), and Class I is usually exempt unless significant risk.

**2. Risk under 21 CFR 812.** Implants are among the Significant Risk (SR) criteria, with life-support devices and those of substantial diagnostic or therapeutic importance. The study therefore takes the full Investigational Device Exemption (IDE) route: submission to FDA with a 30-day review, then institutional review board (IRB) approval, then study start. Investigational labeling, annual FDA reports and safety reports also apply. Had the device been Non-Significant Risk (NSR), an abbreviated IDE with IRB approval and an NSR determination would have sufficed, with FDA still able to audit.

**3. Predicate.** For the 510(k) pathway, the draft leverages the predicate device's safety data and justifies a similar safety profile.

**4. Sponsor duties.** The IDE, safety and annual reports and amendments are the sponsor's regulatory submissions. The sponsor also holds overall oversight, funding, monitoring and quality assurance, data management (eCRF, the electronic case report form, and database), safety reporting, supplies, site support and closeout (final report, results posting, archiving).

**5. Board.** Being large and multi-site calls for a data and safety monitoring board. The draft describes 3-7 independent experts (clinical, biostatistician, ethicist) under a formal charter, meeting quarterly, semi-annually or annually in closed (unblinded) and open (blinded) sessions. They review unblinded safety and efficacy data, assess benefit-risk, evaluate stopping rules and recommend continuing, modifying or terminating.